**Glossary: event vocabulary for Claude Managed Agents in the PHP SDK**

These terms apply to the beta Managed Agents API as exposed in PHP under `$client->beta->sessions->events`.

**Tailing.** Following a session's events live. The method is `streamStream($session->id, ...)`, which opens a server-sent events (SSE) connection.

**History.** Events that have already happened, returned by `list($session->id)`.

**Sending.** Posting your own events into the session, such as the result of a custom tool, with `send($session->id, events: [...])`.

**Polling.** Reading events through `list()` with no SSE connection at all. The pager walks through every item:

```php
foreach ($client->beta->sessions->events->list($session->id)->pagingEachItem() as $event) {
    echo "{$event->type}: {$event->id}\n";
}
```

**`agent.message`.** The event that carries the agent's output. Its `$event->content` is an array of content blocks and not a string. To display the text, filter on the block type:

```php
foreach ($event->content as $block) {
    if ($block->type === 'text') {
        print($block->text);
    }
}
```

**`agent.custom_tool_use`.** The event in which the agent calls a custom tool, meaning a tool that your own code executes and answers.

**`evaluated_permission`.** The field to inspect on an `agent.custom_tool_use` event before doing anything else with it. It sets the limits on what your code may do with the call.

**`ask`.** A permission value that requires confirmation of the call ahead of execution. The tool runs only after that confirmation.

**`deny`.** A permission value that rules out both steps: the tool is not executed, and no result is sent for the call, not even a short message saying that it was skipped.